**Minimal Python example for the Claude advisor tool?**

*Need Sonnet doing the work and Opus advising. Which model ID goes where?*

The top-level `model` is the executor, the model that does the task. The `model` inside the tool definition is the advisor, the model consulted for guidance. Because the advisor tool is in beta, use the Python SDK's `client.beta.messages.create` with the `advisor-tool-2026-03-01` beta:

```python
client = anthropic.Anthropic()

response = client.beta.messages.create(
    model="claude-sonnet-5",
    max_tokens=16000,
    betas=["advisor-tool-2026-03-01"],
    tools=[
        {
            "type": "advisor_20260301",
            "name": "advisor",
            "model": "claude-opus-5-6",
        }
    ],
    messages=[
        {
            "role": "user",
            "content": "Build a concurrent worker pool in Go with graceful shutdown. Keep it brief.",
        }
    ],
)

print(response)
```

Here `claude-sonnet-5` executes and `claude-opus-5-6` advises. The tool's `type` must be `"advisor_20260301"` and its `name` must be `"advisor"`.